A fleet-maintenance agent reports "saved" after recording a repair note, and its transcript shows a successful tool call. Next week the note is missing. The developer searches the agent's events for an error and finds none.

With Claude Managed Agents (beta) in a self-hosted sandbox, check the worker's log instead. The worker is the process that syncs a memory store, the agent's persistent notes, with local files. For a store attached with `access: "read_write"`, a memory that changed in both places since the previous sync is a conflict. If the store's copy changed and the agent changed or deleted its file, the store's version wins and the agent's work is discarded. The tool call still succeeded, and nothing tells the agent. The only sign of the loss is a warning in the worker's log, so the agent's own report cannot reveal it.